Finding a directory of an old session's notes on a worker host usually has a simple cause in self-hosted Claude Managed Agents: the worker was killed. A normal teardown deletes the downloaded memory store files, while a killed process leaves them where they were. The store itself remains hosted by Anthropic, so what is left behind is the working copy. Look for it under `/mnt/memory/`, the path where the Python, TypeScript or Go SDK worker places each attached store.